Before extending a forecast across hundreds of cells, a junior finance analyst wants to be sure the formulas point where she thinks they do, especially since her data came through pandas first. The xlsx skill in the excel-demo of the anthropics/claude-agent-sdk-demos repository lists three essential verification checks.

The first is to test 2-3 sample references and confirm they pull the correct values before building the full model. The second is column mapping: the column letters in Excel must match the intended column numbers, and the skill's example is that column 64 is BL, not BK. The third is the row offset. Excel rows are 1-indexed, so DataFrame row 5 (a DataFrame being the pandas table) corresponds to Excel row 6. If the analyst writes a formula for DataFrame row 5, the reference belongs on Excel row 6.